A session in Managed Agents, a beta feature of the Claude API, is made up of execution threads in a fixed arrangement: one primary thread, plus zero or more child threads. The primary thread is always there, while child threads may be absent or numerous. The Claude API represents such a thread as a `BetaManagedAgentsSessionThread` object, which Get Session Thread returns.